A PDF compliance evidence report built from live BigID MCP (Model Context Protocol) data can be generated through Claude. The standard it is measured against may be a regulation, law, executive order or supervisory framework identified by name, or else an uploaded custom policy. The BigID plugin on the Claude marketplace provides this through its `bigid-regulations-and-frameworks` skill.